**Why "Ineligible"? I assumed it meant something was wrong with our S3 bucket.**

Check your organization's policy on Anthropic Human Review. The **Enterprise Frontier Safeguards** card in the Claude Console might show **Ineligible** when that policy requires Anthropic Human Review, because Enterprise Frontier Safeguards (EFS, in beta) needs Anthropic Human Review off. Ask an admin to change the policy.

The policy is only one of two conditions. Your organization also needs Anthropic's approval to turn off Anthropic Human Review. If it lacks that approval, have an Organization Admin accept the terms, or ask your Anthropic account team when the terms aren't offered.